Retrieve a Vault (`GET /v1/vaults/{vault_id}`), a beta Claude API endpoint that fetches a Claude Managed Agents credential vault, lists three request headers, each marked optional:

- `anthropic-version`, a string
- `anthropic-beta`, an array of AnthropicBeta values
- `anthropic-workspace-id`, a string

The example curl requests for this endpoint still send the first two, with the values `2026-10-21` and `managed-agents-2026-04-01`.